**New to this. I applied the Deployment for the Claude Code self-hosted Agent Proxy, and the pod sits in `ContainerCreating`. Did I break something?**

If you haven't created the key's Secret yet, this is expected: the example pod stays in `ContainerCreating` until that Secret exists. Order matters for the next steps. Limit the pod's network access first, such as with a NetworkPolicy. Only then place the Agent Proxy key in a Secret named `agent-proxy-key` in the `agent-proxy` namespace. In your own terminal, this command reads the key without echo:

```bash
read -rs KEY && [ -n "$KEY" ] && printf '%s' "$KEY" | kubectl --context '<context>' -n 'agent-proxy' create secret generic 'agent-proxy-key' --from-file=agent-proxy-key=/dev/stdin; unset KEY
```

Don't use `kubectl apply` or `--from-literal` for the key. By default, the first copies the value into an annotation, and the second puts it on the command line.